**Q: Since Ramp lets you approve bills, I figured a report from the Small Business plugin's report-builder skill could approve them as it goes. Right?**

No. The report-builder skill in Anthropic's Small Business plugin uses Ramp read-only. Ramp's write actions, which are approving or rejecting a bill and marking a bill ready to sync, belong to the plugin's `ap-processor` skill and never to a report.

A report can still read a good deal from Ramp. According to the report-builder skill, Ramp carries real business and treasury account balances with history, vendor bill detail and natural-language spend analytics, on top of card spend, expense categories, receipts and reimbursements.